The demand-intake skill in Anthropic's claude-for-legal litigation-legal plugin asks what happened and when, since dates matter for statutes of limitations and notice periods, and what evidence is available. It invites the user to share the underlying contract, correspondence or evidence so the draft is sharper. On legal basis, it asks for specific contract provisions, governing law, and statutes or rules relied on. Placeholders are acceptable there because the draft flags `[CITE:___]` anyway.